In a Claude structured outputs schema, `const` pins a field to one value and `enum` lists the values it may take. The output matches those values exactly:

```json
{
  "type": "object",
  "properties": {
    "version": { "const": 2 },
    "size": { "enum": ["S", "M", "L"] }
  },
  "required": ["version", "size"],
  "additionalProperties": false
}
```

Only strings, numbers, booleans, and nulls are allowed as values. Complex types within an enum return a 400 error. Some rules and limits differ on Claude 5.5 and earlier models.